Marcus administers accounts for a small analytics team. An analyst asks him for "the key" so she can try a notebook in which Claude answers questions from a collection of papers, and Marcus prepares only an Anthropic key.

One key is not enough. The notebook is the Claude Cookbook tutorial "Claude RAG agents with LangChain v1" (March 14, 2024), and it relies on three services, each needing its own API key: Claude as the language model, Voyage AI for embeddings (vector representations of the text), and Pinecone as the vector database that stores and queries them. The Pinecone key is described as free. The tutorial keeps the three keys in Python variables, with placeholders to replace:

```python
# Insert your API keys here
ANTHROPIC_API_KEY = "<YOUR_ANTHROPIC_API_KEY>"
PINECONE_API_KEY = "<YOUR_PINECONE_API_KEY>"
VOYAGE_API_KEY = "<YOUR_VOYAGE_API_KEY>"
```

Marcus therefore has two more keys to obtain, from Voyage AI and Pinecone.